**`StringEquals` block for a customer's AWS KMS key**

The `StringEquals` block in the key policy is one of two things a customer changes from Anthropic's AWS KMS key guide when creating a key for a platform that uses Enterprise Frontier Safeguards (EFS) on Claude Platform. The replacement carries the platform's organization UUID and the customer's user profile ID:

```json
"StringEquals": {
  "kms:EncryptionContext:anthropic:org_uuid": ["<ORGANIZATION_UUID>"],
  "kms:EncryptionContext:anthropic:user_profile_id": ["<USER_PROFILE_ID>"]
}
```

The other change is that the key isn't limited to specific workspaces. Once the key exists, the customer returns its ARN to the platform.